Seed navigation is one of the required features in the algorithmic-art skill of Anthropic's anthropics/skills repository. A seed is the number that fixes the artwork's randomness so the output can be reproduced. The artifact must display the current seed number, offer "Previous" and "Next" buttons to cycle through seeds, provide a "Random" button, and include an input field for jumping to a specific seed. When the user requests it, Claude is also to generate 100 variations, using seeds 1-100.